Marcus runs the help desk at an architecture firm on Claude Enterprise. He needs to know which installation setting applies to a Plugin in a company collection when nobody has configured that Plugin individually.

The field he needs is `default_installation_preference`, returned by List Plugin Marketplaces (`GET /v1/organizations/plugin_marketplaces`) in the Claude API's Plugins API. A plugin marketplace is where Plugins live. For an organization marketplace, this field is the organization-wide setting that every Plugin in it gets when the Plugin has no setting of its own. The named values are `required`, `auto_install`, `available` and `not_available`, and a value the API does not yet name is returned as stored.

The field is null for a member's personal marketplace, so adding `owner_type=organization` to the query drops those rows. The Plugins API is unavailable to Claude Platform (Claude Console) organizations and to organizations with HIPAA readiness enabled.